**Design note: the eval query set for an Agent Skill's description**

*Purpose.* The query set tests whether an agent invokes an Agent Skill for the right prompts. Each entry pairs a prompt with a label:

```json
[
  { "query": "my manager asked me to chart revenue by region from ~/Downloads/report_final_v2.xlsx, can u do it", "should_trigger": true },
  { "query": "whats the quickest way to convert this json file to yaml", "should_trigger": false }
]
```

*Scoring.* An entry passes when behavior matches its label. With `should_trigger` set to `true`, the skill must be invoked. With `should_trigger` set to `false`, it must not be.

*Realism.* Real user prompts contain context that generic test queries lack, so queries are written the way people type. They carry file paths, personal context, specific details (column names, company names, data values), and casual language with abbreviations and an occasional typo. The first entry above combines several of these.

*Split.* A description optimized against every query risks overfitting: it works for those exact phrasings and fails on new ones. The set is therefore divided. About 60% forms the train set, used to identify failures and guide improvements. About 40% forms the validation set, which is set aside and used only to check whether improvements generalize.

*Rules for the split.*

- Both sets hold a proportional mix of should-trigger and should-not-trigger queries, so the positives do not all end up in one set.
- Queries are shuffled randomly before splitting.
- The split stays fixed across iterations so that results are comparable.

*Storage.* The two sets can live in `train_queries.json` and `validation_queries.json`, and the eval script runs against each one separately.